A grades 3–5 student who writes a claim but cites nothing from the investigation has not finished the task, and neither has one whose evidence lacks reasoning that ties it to a science idea. That standard of completeness applies whenever a lesson at this level involves investigation, because each such lesson must include CER, short for Claim-Evidence-Reasoning, writing. The rule is one of the grades 3–5 non-negotiables in the science reference loaded by the `k12-lesson-plan-creation` skill, part of Anthropic's k12-teacher-skills repository.